**Writing new thinking code for a 4.6 model**

Which form of extended thinking belongs in a new Claude API integration on Sonnet 4.6 or Opus 4.6? Adaptive thinking does. The fixed-budget parameter, `budget_tokens`, is deprecated on both models. Its status there is deprecation, short of the removal that applies on Opus 4.7+ and Sonnet 5+, but new code has no reason to build on it. The TypeScript request field to send is `thinking: { type: "adaptive" }`:

```typescript
thinking: { type: "adaptive" }, // Opus 4.6, Sonnet 4.6
```